Fatima added one custom variable to her agent's configuration, and afterward the subprocess no longer had `PATH` or her other inherited variables.

The cause is the `env` option of `query()` in the TypeScript Agent SDK. It defaults to `process.env`, but once set, it replaces the subprocess environment instead of merging with `process.env`. The fix is to spread the existing variables first:

```typescript
import { query } from "@anthropic-ai/claude-agent-sdk";

for await (const message of query({
  prompt: "Run the build",
  options: {
    env: {
      ...process.env,
      YOUR_VAR: "value",
      CLAUDE_AGENT_SDK_CLIENT_APP: "build-helper",
    },
  },
})) {
  console.log(message);
}
```

The `CLAUDE_AGENT_SDK_CLIENT_APP` variable is an optional addition that identifies her app in the User-Agent header. If a value still looks wrong, Fatima should check her settings files, because a settings file's `env` block can override the values passed here.